**Reply to a customer's cloud administrator about the two EFS roles for erasure and checks**

Thanks for reading the Terraform copy for your Amazon S3 bucket. That copy is for review only. To set up Enterprise Frontier Safeguards (EFS) storage for Claude Platform, run only the file from the **Connect storage** dialog box.

You asked whether the media-erasure role can open what it deletes. Its policy, `anthropic-media-erasure`, grants no `s3:GetObject`, and it also lacks `s3:PutObject`, `s3:DeleteObject` and every KMS action. `ListMediaVersions` lists versions and `HardDeleteMediaVersions` deletes them, under `media/*` and `safeguards-data/media/*` only.

You also asked why `anthropic-verify`, the policy for "Test setup" and later checks, runs to nine statements. Five carry a comment that Anthropic did not make the call when the file was written and that the grant spares you a later update:

- `ReadInventoryManifests`
- `ListInventoryReports`
- `ReadBucketTags`
- `ReadIntelligentTieringConfiguration`
- `DescribeBucketKey`

The uncommented four are `ProbeUnderVerifyPrefix`, `ListVerifyVersions`, `ReadBucketConfiguration` and `EncryptAndDecryptThroughS3`.

The two inventory grants are narrow. The role can run `s3:ListBucket` on `inventory/*` and `safeguards-data/inventory/*`, yet among inventory objects it can read only `manifest.json` and `manifest.checksum`. Nothing in the policy gives it object access under `slab/`, `media/`, `transcripts/` or the review prefixes.

On your KMS key, `EncryptAndDecryptThroughS3` permits `kms:GenerateDataKey` and `kms:Decrypt` with one condition, that `kms:ViaService` is S3. The transcripts and review policies repeat that statement unchanged. Their S3 statements test `aws:SourceIdentity`, the caller's stated purpose, but this KMS statement does not.